A department head notices that her staff shy away from harder assignments, and she is curious whether an AI assistant has changed that at any company. Anthropic's Claude Enterprise case study on GitLab says GitLab team members were taking on more complex tasks, using Claude as an extension of their capabilities.

Taylor McCaslin, GitLab's product lead for AI and ML tech, explained it this way: "Claude offers our team members a tool that feels like an extension of their work and expertise, allowing us to take on more complex tasks and deliver greater impact while ensuring GitLab's IP remains private and protected." IP here means intellectual property. The statement is McCaslin's assessment of GitLab's use of Claude for Work.